**Can someone give me the full rundown of `anthropic-maintenance`? I'm new to the EFS storage roles.**

`anthropic-maintenance` is the policy on the maintenance role in Claude Platform's Enterprise Frontier Safeguards (EFS) S3 setup. Under `slab/`, `media/`, `slab-manifest/` and the same folders inside `safeguards-data/`, it gets, puts and soft-deletes objects. Soft-deleting means `s3:DeleteObject`; the role never removes an object version.

Its remaining S3 grants are:

- `s3:GetObject` on inventory reports under `inventory/` and `safeguards-data/inventory/`.
- `s3:ListBucket`, confined to the retention and inventory prefixes.
- Reads of the bucket configuration.
- `s3:ListBucketMultipartUploads`, which Anthropic did not call when the file was written. It's included so that using it later requires no update.